**The Activity Feed and omitted attestations**

The Activity Feed records Security posture attestations, including the kinds that the Claude Compliance API Security posture response leaves out. That gap is why `"attestation": null` on a control cannot serve as evidence that no one attested to it. The response is especially selective for automatic controls: every attestation it shows on one is an accepted risk, so a Completed or Failed attestation on an automatic control never appears there.